**Two traces through a narrowed window**

Suppose a plant using the data-consolidate skill of the Claude for Manufacturing plugin narrows its join to a date overlap that falls in August. Two common traces show why the skill's `join-keys.md` rules keep some older records.

**A breakdown.** The asset ID links a machine to its downtime and its maintenance history, with the CMMS (maintenance management system) connector or maintenance export as source of truth. The `downtime_events` tab is activity, along with `production_output`, `inspection_results`, `plan` and `operation_actuals`, so it is scoped to the overlap and a row outside it is Class 7, the class for out-of-window rows. The `maintenance_work_orders` tab is reference history, kept for a lookback before the window start, because a repair from June is how a breakdown is read in August.

**A heat of material.** The lot/batch number links material, the parts made from it and the customers who received them, with the MES (manufacturing execution system) or quality export as source of truth. The `lots` tab, `purchase_orders` and their receipts, and `ncrs` are also reference history. A receipt from before the window is how a heat is traced to the production work orders it fed.

The lookback is the Plant context's value where one is set, and otherwise 180 days, reported as a default and not plant-set. History is labelled as such and never counted in the window's totals. No record becomes Class 7 because narrowing removed the history explaining it.

Orders follow their status. Open `sales_orders` lines and open `production_work_orders` stay in scope regardless of date, including a sales order line that has only a promised date. Once shipped or closed, they are activity, scoped by their own ship or close date.